**Post-incident review: two failures in one week on Claude Models on Google Cloud (Anthropic managed)**

**Background.** A document-summarizing service, written in Python, calls Claude through Claude Models on Google Cloud (Anthropic managed), which is the Claude API run by Anthropic and reached through a Google Cloud project. It creates its client like this:

```python
from anthropic import AnthropicGoogleCloud

client = AnthropicGoogleCloud()
```

**Tuesday: permission error.** A newly deployed worker ran under an identity that could not call the service. The engineer on duty opened a ticket with Anthropic Support, treating it as an API error. It was really an access problem, and access belongs to Google Cloud Support, while API errors belong to Anthropic Support. The team found the cause on its own: the identity lacked `roles/claude.user`, the IAM role each calling identity is granted. The permissions, roles, and audit log types for this product are listed in its IAM permissions reference at https://platform.claude.com/docs/en/api/claude-models-on-google-cloud-anthropic-managed-iam-permissions.

**Friday: not enough capacity.** Traffic grew until the service reached its rate limits. This time the engineer went to Google Cloud Support, assuming capacity was tied to the Google Cloud account. Rate limits are part of what Anthropic Support handles, together with models and API errors, because Anthropic Support is responsible for Claude itself.

**Actions.**
1. Add https://support.claude.com/en/articles/9015913-how-to-get-support to the alert text as the contact for model questions, API errors, and rate limits.
2. Request higher rate limits by following Anthropic's rate limits guidance for Claude Models on Google Cloud (Anthropic managed).
3. Grant `roles/claude.user` to each new worker identity as part of deployment.